The product owner of a small scheduling bot wants to know when an account adds the bot in Zoom and when an account removes it. Zoom Team Chat reports both moments as webhook events, which are POST requests sent to the bot's server at its Bot Endpoint URL. The Team Chat webhook guide in the Zoom plugin, a partner-built Claude plugin, lists three events tied to setup and lifecycle. `bot_installed` fires at installation, when the bot is added to an account. `app_deauthorized` fires at uninstallation, when the bot is removed from an account. The third, `endpoint.url_validation`, fires at setup only, when the Bot Endpoint URL is configured or changed. The owner's engineers watch `bot_installed` for additions and `app_deauthorized` for removals.